# Growing a Python browser driver in stages

The browser use tool lets Claude navigate, read and interact with webpages. In the Anthropic Python SDK, the beta browser toolset connects that tool to a driver, the code that operates the browser. A custom driver subclasses `BetaAbstractBrowserToolset20260801` and overrides one method, called a member, for each action its browser supports. Nothing forces you to write them all at once.

**Stage 1: navigation only.** Override `navigate`. Like every member, it receives two things: the call context and the input as a typed object. Python keeps those input types in `anthropic.types.beta`:

```python
from anthropic.types.beta import BetaBrowserNavigateInput
```

The SDK sends every member you haven't written to the API as disabled. Should Claude call one of them regardless, the SDK answers with an error and the run carries on, so a partial driver is usable.

**Stage 2: sight.** Add `screenshot`, then `zoom`. Both return `BetaScreenshotResult`, and Claude receives one image block from either.

**Stage 3: text.** Add any of `read_page`, `get_page_text`, `find`, `read_console`, `read_network` and `javascript_exec`. Each returns a plain string, which Claude reads as is. You don't need a placeholder for a page with no text, because an empty string reaches Claude as `(empty)`.

**A trap between stages.** Overriding `execute`, the method used for before and after hooks, changes the disabling rule. The SDK then counts every member as implemented, and Claude is offered every member that is on by default, including those you haven't built. Turn those off through `configs`, using entries of the form `{"find": {"enabled": False}}`, until they exist.